**A short line for the user, with reasoning kept back**

"Tokens in auth.py last an hour. Checking whether session.py refreshes them." A note like this tells a user what an agent is about to do before its `read_file` call, and it can be displayed while the model's reasoning remains out of view. On Claude Sonnet 5.5, `type: "between_tools"` returns such notes with no beta and no reasoning blocks. `display: "summarized"` is a poor fit for the goal, because nothing there distinguishes notes from reasoning. Claude Platform calls these between-call notes progress updates.